**The `Advising` line in Claude Code**

The `Advising` line appears in the Claude Code transcript, with the advisor model's name, while Claude is calling the advisor, a deprecated tool for consulting a second model. Once the result returns, the line reports one of three outcomes:

* **Reviewed**: the advisor reviewed the conversation. Press `Ctrl+O` to read its guidance when readable guidance was returned.
* **Declined**: the text is `Advisor declined to advise on this request`. `Ctrl+O` shows the reason, if the advisor gave one.
* **Unavailable**: the call failed, and the text is `Advisor unavailable (<error_code>)`, with the code the call returned.